A yoga instructor has only a loose idea for a studio print, something about early mornings and stillness. She isn't sure whether those few words will be ignored or followed so literally that the result is dull.

The canvas-design skill in Anthropic's anthropics/skills repository, which instructs Claude on creating posters and art, aims for neither. It describes what Claude receives as "Some subtle input or instructions by the user that should be taken into account, but used as a foundation; it should not constrain creative freedom." Her words are to be considered, and they serve as the base for what the skill calls a design philosophy, an aesthetic movement written out before any artwork is made. They are not to act as a limit on the creative choices built on top. Mornings and stillness would be the starting point for the philosophy that the print then expresses visually.